One exporter at a media company handles both Claude chats and cloud sessions, and long connector text keeps arriving clipped in the session files. The developer reused the size setting from his chat code. Both exports use the Compliance API, whose session endpoints serve Claude Enterprise organizations.

In some organizations, Claude passes connector text through a file, and the tool result normally ends with extra `text` entries holding it. In remote session transcripts, each entry is truncated to 10,000 bytes by default, and `tool_result_max_bytes=-1` returns more:

```bash
curl --fail-with-body -sS -G \
  "https://api.anthropic.com/v1/compliance/apps/sessions/remote/cse_01WpQrStUvXyZaBcDeFgHjK6/messages" \
  -H "x-api-key: $ANTHROPIC_COMPLIANCE_ACCESS_KEY" \
  -H "anthropic-version: 2026-10-21" \
  --data-urlencode "tool_result_max_bytes=-1"
```

Chat messages differ in unit and name: their default is 10,000 characters, and the parameter is `tool_result_max_chars`. The exporter needs the matching parameter on each path.